**While reviewing a teammate's pull request, I noticed our Microsoft Foundry integration only lists plain `anthropic` as a Python dependency. Did they forget something?**

Nothing is missing. The base package of the Anthropic Python SDK already includes Microsoft Foundry support, so the plain install is correct:

```bash
pip install anthropic
```

Foundry differs here from the SDK's other cloud integrations, each of which is installed through a pip extra, a bracketed name after the package. Amazon Bedrock uses `anthropic[bedrock]`, Claude Platform on AWS uses `anthropic[aws]`, Claude Models on Google Cloud (Google managed) uses `anthropic[vertex]`, and Claude Models on Google Cloud (Anthropic managed) uses `anthropic[google_cloud]`. For Foundry, your teammate needs no extra at all.